**How do I clear a Claude Code error about something being mounted in a worktree?**

*I have a disk mounted in a subfolder of my worktree. Claude Code complains that it "is mounted in the worktree". What does it expect me to do?*

Unmount it, then repeat the action. Claude Code has two wordings for this situation, `is mounted in the worktree` and `has something mounted at`, and both have the same remedy. A disk or a folder is mounted somewhere inside the worktree, the separate working folder that the session uses.

Find the disk or folder that is mounted inside the worktree and unmount it. In your case, that is the disk in the subfolder. Once the mount is gone, try the action again.